**Briefing: what the Common Room prospect skill loads and what it shows**

*What it is.* The prospect skill ships in the partner-built Common Room plugin within Anthropic's anthropics/knowledge-work-plugins repository on GitHub. Using Common Room's Prospector, it assembles targeted lists of accounts or contacts and saves those that fit to Common Room and a segment. Its triggers include "qualify this attendee list", "which of these leads fit our ICP" and any other list-building request.

*Context about the user.* The skill directs Claude to fetch the `Me` object for the user's segments. When prospecting against `Organization` records, which are accounts already in Common Room, the search stays within "My Segments" unless the user wants it broader. The filters that each object type offers are checked with `commonroom_get_catalog`.

*Context about the company.* "Company context" means what the user's company sells and who it sells to, its ICP. A plain lookup doesn't call for it, and Claude is told to load it only when a step uses fit, ICP or positioning. The order of sources is fixed:

1. `Me.company`, which holds the company's name, domains and a summary.
2. If that is empty, a lookup of the company as an Organization.
3. Next, a web search.
4. If neither helps, a question to the user, asked once per session.

*Presentation rules.* Results are to be ordered by signal strength or fit score where those are available, not alphabetically. Only what the query returned may appear, and a missing field is shown as "—". Two conditions earn a flag on a result: thin data, or a most recent signal older than 90 days.